**Sorting three bug reports by their wording**

Marcus maintains the MCP server behind a recipe-database connector, and three users have sent him screenshots from Claude, each with different text. He wants to know where to begin with each.

Claude has three main error messages for MCP connectors, and the wording points to the stage that broke:

- "Couldn't reach the MCP server" means Claude could not complete the connection handshake with the server.
- "Authorization with the MCP server failed" means the OAuth sign-in flow started but never finished, or the server URL redirects to a different host.
- "Unexpected error while invoking tool" means the connector is already connected, but a call to one of its tools failed.

Marcus can therefore send the first report to connection checks, the second to OAuth and redirect checks, and the third to the failing tool call. Each message has several possible causes.